**Jitter in Claude Code session-scoped scheduled tasks**

Jitter is the offset Claude Code applies to session-scoped scheduled tasks, the prompts Claude runs on a schedule inside a session. It can start a recurring task late or a one-shot task early, so that many sessions don't call the API at the same moment. The actual due time appears in the terminal row under Claude's `CronCreate` call, after the schedule, for example `next run 10:21 AM`. The rows under a `CronList` call show it too. These next run times require Claude Code v2.1.299 or later.